A house cleaner has just worked up the nerve to ask one client for a raise, using a chat tool to draft the request, and she wonders whether that one conversation is all the tool is meant for. According to Anthropic's customer case study, the National Domestic Workers Alliance (NDWA) sees it differently. NDWA built Ask Aya, an AI support tool for domestic workers built on Claude, and treats it as a door into something larger than any single workplace negotiation. The raise request is one entry point. Behind Ask Aya stands an organization with a community of roughly 400,000 nannies, house cleaners, and home care workers, and the tool includes a built-in handoff to trusted human experts for high-stakes questions. In NDWA's view, the single negotiation a worker brings to Ask Aya leads toward that wider movement.